To have a Claude Managed Agents session write a competitor-pricing report that is graded and revised over as many as 5 iterations, post one event containing the task description, a text rubric and the iteration cap. In TypeScript the event travels in the `events` array of `client.beta.sessions.events.send` (beta namespace), and its type is `user.define_outcome`.

```typescript
const STARTER_RUBRIC = `# Report rubric - starter, tune the criteria
- Includes a summary table with one row per competitor
- No placeholder text, TODOs, or empty sections remain
`;

await client.beta.sessions.events.send(session.id, {
  events: [
    {
      type: "user.define_outcome",
      description: "Write a competitor-pricing report as report.md",
      rubric: { type: "text", content: STARTER_RUBRIC },
      max_iterations: 5,
    },
  ],
});
```